A university's systems administrator is scoping a script that assigns each research group's claude.ai projects to a departmental budget line. She needs an exact list of what the script can do.

The Admin API for project tags, in beta for eligible Claude Enterprise organizations since Dec 10, 2026, supports three actions. It can list tag keys, which are reporting categories like cost code that an organization owner creates in claude.ai. It can add values to a key. And it can set tags on a project. Her script could list the keys, add a value such as CC-4410 under cost_code, then set that tag on the matching project. Afterward, the university's Claude Enterprise usage and cost reports group by those tags, so spend appears under each budget line she assigned.